While a `stream` command of the Anthropic CLI (`ant`) is still running against the Claude API, a developer often wants each event on screen at the moment it comes in. Two choices produce that result: omit the `-r` / `--raw-output` flag, and add `--format yaml` to the command. Naming the format also matters on versions before 2.17.0, where a `stream` at a terminal with no `--format` opens the interactive `explore` interface.